**Memo to a new primary owner of a Claude Enterprise organization**

One task belongs to you and is best finished early: creating the Enterprise Admin API key that lets your security staff sign members out of Claude.

**Why the key matters.** The Admin API has a beta endpoint, `POST /v1/organizations/users/{user_id}/sign_out`, that ends a member's sign-ins on all browsers and devices while leaving their membership in place. Staff will reach for it when a phone or computer goes missing, when a security incident is under way, or when they are examining an account and haven't decided whether to remove it. Tell them that its reach is account-wide: the person also loses sessions in other organizations and on any individual plan.

**What to select.** Choose `write:members`, which the endpoint requires. Add `read:members` if the same key should find members by email address.

**How many to create.** A `write:members` key has effect only in the organization it was created in. Every linked organization therefore needs a key of its own, made by its own primary owner.

**If trouble arrives first.** An owner can open claude.ai organization settings at https://claude.ai/admin-settings, go to the Members page and choose **Sign out everywhere**. The result matches the endpoint for sessions, trusted devices (those registered as trusted for sensitive actions), OAuth tokens and push-notification registrations.

**If the device is yours.** An owner can't apply that action to their own account. Use your account settings in claude.ai to sign out your own sessions.